The seo-ai-visibility skill in Anthropic's small-business plugin has a content rewrite guide that says a page should answer its question within the first two sentences. Its reasoning covers both kinds of reader: "Machines quote openings; people read them and leave if the answer is not there." The guide adds that most small-business pages get the order backwards, with three paragraphs of company history, then the answer, then a phone number in the footer.